A member of a Claude Enterprise organization can ask something brief or hand off an entire project without first picking a tool, because both happen in the same conversation. The earlier step of choosing between Claude chat and Claude Cowork is gone on web, desktop, and mobile alike. This is the result of the unified Claude experience, which merges chat and Cowork into one Claude.